A research software engineer is wiring a lab's older preprocessing scripts into a new single-cell pipeline. The model step fails with complaints about how the count matrix is stored, even though the numbers themselves look fine.

According to the scvi-tools troubleshooting guide in Anthropic's bio-research plugin, sparse matrix errors come from an incompatible sparse format or from code that expects a dense array. Two conversions of `adata.X`, the AnnData object's main matrix, are offered. One converts to CSR, which the guide calls the most compatible format, using scipy's `csr_matrix`. The other converts to dense, but only when the data is small enough: cells times genes below 1e8.

```python
from scipy.sparse import csr_matrix

if hasattr(adata.X, 'toarray'):
    adata.X = csr_matrix(adata.X)

# Or convert to dense if small enough
if adata.n_obs * adata.n_vars < 1e8:
    adata.X = adata.X.toarray()
```